Marisol works as an independent security consultant, and she has noticed something in Claude Code, Anthropic's agentic coding tool, that might be a weakness. She hesitates, wondering whether the company welcomes outsiders who look for problems and report them.

Anthropic states its position in the Claude Code security policy, the SECURITY.md file of the anthropics/claude-code GitHub repository. The policy says: "The security of our systems and user data is Anthropic's top priority." It continues: "We appreciate the work of security researchers acting in good faith in identifying and reporting potential vulnerabilities."

The appreciation is addressed to researchers who act in good faith, and it covers both finding potential vulnerabilities and reporting them. For Marisol, the same policy gives the next step: once a vulnerability is validated, Anthropic asks that it be reported through the submission form on HackerOne, where its security program is managed.